Before every run of her commit-summary agent, Fatima executes a git command by hand and pastes the output into the agent's instruction file so that Claude works from the current state of the repository. She forgets often enough that summaries go stale.

Agent Skills, the `SKILL.md` instruction files used by Claude Code and by Claude Agent SDK sessions, can do this step themselves through dynamic context injection. A line written as `` !`command` `` runs before Claude sees the skill content. Fatima puts the command in the skill:

```markdown
---
name: commit-summary
description: Summarize uncommitted git changes for a commit message
---

!`git status`

Summarize the changes above as a commit message.
```

Saved as `.claude/skills/commit-summary/SKILL.md`, the skill runs `git status` first and supplies the context she used to paste. She can dispatch it with `/commit-summary`.